**Troubleshooting: reading Claude API streaming events**

These entries follow the reference answers in the evaluation set of the Claude Cookbook guide "Retrieval augmented generation" (July 2, 2024), and they describe Claude API streaming as of that date.

*Symptom: a handler for text events looks for `text` at the top level of the event.*

A `content_block_delta` event carries an incremental piece of a content block. For text, its two required fields are `index` and `delta`. The delta's `type` and its `text` sit one level down:

- `index`
- `delta`
  - `type`
  - `text`

Treating `type` and `text` as the two required top-level fields is a mistake. It drops `index` and lifts two nested fields out of `delta`. Read the text from inside `delta`.

*Symptom: logic written for Text Completions streaming does not fit a Messages API stream.*

The two formats differ in structure. A streaming response from the Messages API can hold multiple content blocks, and those blocks can be of varying types, which makes it more complex than a Text Completions stream. Handling should allow for more than one block and more than one kind of block. The deltas vary as well: a `content_block_delta` event can contain a `text_delta` or an `input_json_delta`.

*Symptom: an `overloaded_error` event arrives in the stream.*

This error event occurs during periods of high usage. Its counterpart in a non-streaming context would normally be HTTP status code 529. An application that makes both streaming and non-streaming calls can therefore meet the same overload condition in two forms, as the `overloaded_error` event in one case and as status 529 in the other.